**What goes in `Data`: bytes or a string?**

*So I've loaded a floor plan from my drive as a byte array, and I'm unsure whether that's ready to send to Claude or needs another step.*

It needs one more step. `Data` on a `Base64ImageSource` is set to a base64 string, so encode the bytes first. With the Claude API's C# SDK, a local image takes three moves: read it with `File.ReadAllBytes`, convert it with `Convert.ToBase64String`, and assign the string to `Data` together with a `MediaType`:

```csharp
string imageData = Convert.ToBase64String(File.ReadAllBytes("floorplan.png"));

var content = new List<ContentBlockParam>
{
    new ImageBlockParam { Source = new Base64ImageSource { Data = imageData, MediaType = MediaType.ImagePng } },
    new TextBlockParam { Text = "How many rooms are shown?" },
};
```

Use that list as the `Content` of a `UserMessageParam`. The snippet needs the `System`, `System.Collections.Generic`, `System.IO` and `Anthropic.Models.Messages` namespaces.